**A Claude plugin with rules for ClickHouse schemas, queries and ingestion**

Developers who want rules for designing ClickHouse schemas, optimizing ClickHouse queries or loading data into ClickHouse can find a plugin for that purpose in Claude's marketplace. The plugin's headline description counts 28 best practice rules across those three subjects and says that they are prioritized by impact. It is named ClickHouse Best Practices, and its page sits at claude.com/marketplace/plugins/clickhouse-best-practices.